# How to verify a Claude Code download on Windows

This procedure checks a `claude.exe` in the current directory against the signed release manifest, a file named `manifest.json` that lists a SHA256 checksum for each platform's binary. Steps 1 to 3 need a POSIX shell with `gpg` and `curl`, so run them in Git Bash or WSL. Step 4 works in PowerShell.

**1. Import Anthropic's release signing key and display its fingerprint.**

```bash
curl -fsSL https://downloads.claude.ai/keys/claude-code.asc | gpg --import
gpg --fingerprint security@anthropic.com
```

The output must include:

```text
31DD DE24 DDFA B679 F42D  7BD2 BAA9 29FF 1A7E CACE
```

**2. Fetch the manifest and its detached signature.** Set `VERSION` to your release. Signatures exist from `2.1.89` onward.

```bash
REPO=https://downloads.claude.ai/claude-code-releases
VERSION=2.1.89
curl -fsSLO "$REPO/$VERSION/manifest.json"
curl -fsSLO "$REPO/$VERSION/manifest.json.sig"
```

**3. Verify the signature.**

```bash
gpg --with-fingerprint --verify manifest.json.sig manifest.json
```

Look for `Good signature from "Anthropic Claude Code Release Signing <security@anthropic.com>"`. The line `WARNING: This key is not certified with a trusted signature!` is normal for a newly imported key under default settings. Proceed only if the `Primary key fingerprint` line equals the fingerprint above and `BAD signature` does not appear. In any other case, do not use the manifest.

**4. Hash the binary in PowerShell.**

```powershell
(Get-FileHash claude.exe -Algorithm SHA256).Hash.ToLower()
```

Compare the result with `platforms.<platform>.checksum` in `manifest.json`. The equivalent commands are `sha256sum claude` on Linux and `shasum -a 256 claude` on macOS.